`anthropic.MessageBatchGetParams{}` is the empty params struct that the Anthropic Go SDK expects after the batch ID when fetching a Claude message batch. It follows a rule that covers the whole `client.Messages.Batches` service, the Go interface to the Message Batches API: each method takes a params struct after the batch ID, even when that struct has nothing in it.

```go
batch, err := client.Messages.Batches.Get(ctx, id, anthropic.MessageBatchGetParams{})
if err != nil {
    log.Fatal(err)
}
```